`user_ids` lets one Spend Limits API call fetch effective caps for a batch of Claude Enterprise members. An effective cap is the spend limit that applies to the member. Every returned row pairs `period_to_date_spend` with the cap in `amount`, where `null` means unlimited and `"0"` means included usage only. The Python SDK example prints spend against cap for two members:

```python
client = anthropic.Anthropic()

effective_limits = client.beta.organization.spend_limits.effective.list(
    user_ids=["user_01AbCdEfGh", "user_01JkLmNoPq"], limit=100
)

for effective_limit in effective_limits:
    scope = effective_limit.scope
    if scope.type == "user":
        amount = effective_limit.amount or "unlimited"
        print(f"{scope.user_id}: {effective_limit.period_to_date_spend} of {amount}")
```